**Briefing: the `investigation-open` skill in the Employment Counsel plugin**

Anthropic's GitHub repository anthropics/claude-for-legal contains the Employment Counsel plugin, whose folder and command prefix is `employment-legal`. The plugin covers in-house employment law workflows, and its README states that every output is a draft for attorney review, not a legal conclusion. One of the plugin's skills, `investigation-open`, handles the start of an internal investigation.

*When it applies.* The skill's description names the trigger: a complaint or allegation comes in, and the attorney needs to stand up a privileged investigation workspace.

*What it produces.* Opening a new investigation matter with this skill involves three pieces of work. It runs intake, it generates the sources checklist, and it creates the persistent investigation log.

*Where the detail is kept.* The file for `investigation-open` is short, because the working material sits in a separate reference skill called `internal-investigation`. That reference skill holds the detailed intake, the privilege-formation requirements, the sources checklist and the log templates. A note at the end of `investigation-open` says to load it "before doing substantive work."

*The overwrite check.* A new matter may share its slug, the short name that identifies it, with a matter that already exists. The skill's third instruction covers that case: "If a matter with the same slug already exists, warn before overwriting." Claude is therefore told to raise the collision before it replaces the earlier matter.